# Code review: prompts for an automated Claude Code setup

**Under review.** A teammate submitted two prompts. The first is sent by a TypeScript Agent SDK application to a session it launches, and that session's `settingSources` omits `"local"`. The second is sent by a cloud scheduled task.

```text
# Prompt 1: Agent SDK application
/output-style concise

# Prompt 2: cloud scheduled task
/recap
```

**Comment on prompt 1: the switch will be refused.** `/output-style <style>` saves its choice to `.claude/settings.local.json`, and this session never reads that file back. Claude Code declines to write a setting with no effect:

```text
Output styles are saved to local settings (.claude/settings.local.json), which this session doesn't load, so the style can't be changed here.
```

Swapping in `/config outputStyle=<style>` won't help, since it saves to the same file. Please either add `"local"` to `settingSources` and switch again, or, as this is the TypeScript SDK, set `outputStyle` inside the inline `settings` object. A settings file that the session does load, such as the project's `.claude/settings.json` or `~/.claude/settings.json`, can also hold the `outputStyle` key.

**Comment on prompt 2: no summary will come back.** `/recap` runs only on the user's own input. A prompt from a cloud scheduled task or another program gets a notice beginning `/recap only runs when you ask for it yourself in this session`. Remove `/recap` from the task's prompt.

**Suggestion.** Your own Agent SDK application may send `/recap` to a session that it launched, because that counts as your input. So does a `/recap` passed to `claude -p`.